`anthropic_beta_environment` is the Anthropic Terraform provider (beta) resource for a Claude Managed Agents environment, the place where an agent's tools run, such as an isolated cloud container. It takes `name`, `description` and `config`. The configuration below uses limited networking with package managers allowed, so the container reaches package registries and code hosts only.

```hcl
resource "anthropic_beta_environment" "sandbox" {
  name        = "quickstart"
  description = "Cloud sandbox for the quickstart agent."

  config = {
    cloud = {
      networking = {
        limited = {
          allow_package_managers = true
        }
      }
    }
  }
}
```